Signs that technical data is restricted come partly from the documents and partly from context. A drawing's title block or border may carry an ITAR or EAR marking, and a document header may hold a distribution statement or "export controlled". Beyond the documents, the customer program may be a known defence, space or controlled one, as recorded in `## Plant context` when the `onboarding` setup skill runs, or the supplier may be absent from the plant's cleared list for that program. These four indicators belong to Claude for Manufacturing's `supplier-quote-request` skill.